Consider a Claude Messages API request in which a one-turn note follows the user's question, Claude then calls a tool, and the application sends back a `user` message made only of `tool_result` blocks. No person has typed anything new, yet the model no longer receives the note, and the note adds no input tokens from that request onward. The entry itself is still in `messages`. This is how a system message with `clear_at: "next_user_message"` gets cleared: any later user-role message does it. The feature, turn-scoped system messages, is in beta under the `mid-conversation-system-clear-at-2026-08-21` header.